Whether developers take or turn down Claude Code's proposals can be measured per tool with the Claude Code Analytics API. A record might show 45 Edit proposals under `accepted` and 5 under `rejected` for `edit_tool`. The same pair of counts exists for MultiEdit (`multi_edit_tool`), Write (`write_tool`) and NotebookEdit (`notebook_edit_tool`). These four tool entries are grouped under `tool_actions` in the record.